**Removal of Claude-drafted feedback from Claude Code**

On December 7, 2026, Claude-drafted feedback was removed from Claude Code, and a settings key was removed along with it. That key had been limited to two locations: user settings in `~/.claude/settings.json` and organization-deployed managed settings. Anyone who finds it in an existing settings file will see it under the name `feedbackDrafts`.